Developers who already exchange text messages with Claude on Google Cloud's Vertex AI keep the same request-and-reply pattern when they add pictures. What changes is the content of the user message that the server sends: it now holds an image block with the picture next to a text block with the question. The response is still text, in this case an analysis of the image. Claude's vision capability therefore follows the ordinary conversation flow.